Splitting tolls and fuel among carpool riders is the job a commuter app gives Claude Sonnet 5.5. Its prompt ends with "Reply in JSON," and the backend feeds the whole reply to a JSON parser. The parser fails whenever the model explains the split in a paragraph and puts the JSON after it.

When JSON is requested only in the prompt, Claude Sonnet 5.5 often works a multistep problem out in the response text and writes the JSON last. Structured outputs on the Claude API remove this failure wherever they are available, because the response text is then JSON that matches the developer's schema.

One caution applies: the model can then reason only in its thinking, so accuracy can drop when it skips thinking. Prompt-requested JSON is the fallback for cases where structured outputs can't be used, and it needs a parser that keeps the last JSON value in the response.